Yusuf operates a Claude apps gateway. He wants notice before its Google access runs out, and he is unsure which of his network's proxies belong on the gateway's trusted list.

The gateway's logs help with both since Claude Code 2.1.318. That release added a log warning when the Google access token from a federation (`external_account`) credentials file is about to expire. It also improved the log hints about `listen.trusted_proxies`. The hints now say to list only a proxy that adds the connecting address to `X-Forwarded-For` itself. Yusuf watches the logs for the expiry warning, then checks each proxy and leaves off the list any that doesn't add the connecting address to that header itself.